A developer maintains an essay-grading tool whose scores must stay comparable all semester. Seeing `claude-sonnet-5-6` with no date in it, he fears the name might start pointing at a different model, and he goes hunting for a longer version with a date suffix.

He can keep the ID he has. Every Claude model ID is a pinned snapshot, meaning it refers to one fixed model version. That includes the dateless IDs used from the 4.6 generation on, so `claude-sonnet-5-6` is itself the pinned snapshot of Claude Sonnet 5.6.

His worry comes from how older models work. For models before the 4.6 generation, the Claude API alias is a convenience pointer that resolves to a dated ID. For dateless IDs the alias simply repeats the ID: Claude Sonnet 5.6 has `claude-sonnet-5-6` as both.